The dash (—) in the hiring-screener skill's rubric, part of Anthropic's Small Business plugin, marks a criterion that cannot be assessed from what the candidate submitted. It sits alongside the numeric scores of 0 to 3 but is explicitly not a zero. A dash routes the candidate to the "cannot assess" band and generates a question, not a rejection.